**Am I reading this correctly that Zoom uses one call for both allocating and unallocating numbers? And how do BYOC numbers get added?**

You are. In the Zoom Number Management API, as inventoried by the Zoom plugin in Anthropic's `anthropics/knowledge-work-plugins` repository, PATCH `/number_management/allocation` is summarized as "Allocate/Unallocate phone numbers", so both directions go through the single operation `AllocateNumber`. BYOC phone numbers are added through a different path and method, a POST to `/number_management/byoc_numbers`, whose operation ID is `AddBYOCPhoneNumber`.

```
PATCH /number_management/allocation
POST  /number_management/byoc_numbers
```

Both operations sit under the Phone Numbers tag, alongside the calls that list, get, update and delete numbers.